**Computer use and folders in Claude Duet for Mac: excluded organization configurations**

Computer use (in beta) lets Claude see, click, and type in apps that a member allows. Folders let Claude search and read files in folders that the member adds. In Claude Duet for Mac, neither feature is available to an organization with any of these:

- The HIPAA-ready configuration
- Zero data retention (ZDR) for Claude Code
- Customer-managed encryption keys (CMEK)
- A custom data retention period
- FERPA or K-12 settings

The Mac app is offered to organizations on Team plans, and on Enterprise plans in the private beta.